Summarizing without pausing the session, or compacting while holding on to recent turns, repeatedly costs reasoning on Claude Fable 5.2, because preserved thinking on the Claude API rejects or drops `thinking` blocks whose earlier conversation changed. A harness that cannot use a beta is advised to run simple compaction synchronously. One that wants to keep the background or keep-tail design and still be append-only needs on-demand compaction, which is the `compact-2026-09-04` beta.